A backend engineer with years of Rust behind him is drafting comments and error messages for his first pull request to Anthropic's Rust client library. He wonders how much he can assume about whoever reads them.

The CLAUDE.md of anthropics/anthropic-sdk-rust names two readers for docs, comments and messages. One is an SDK engineer who knows little Rust. The other is a Rust engineer who is new to the Claude API. His text has to serve both, so it can rely neither on deep Rust knowledge nor on familiarity with the API.

The rule for style follows. He writes full sentences and uses the standard technical terms, such as returns, deserialize, symlink, localhost and cancel safe. The CLAUDE.md points to the docs of tokio or reqwest as the model for this way of writing.